**Troubleshooting: Claude API token headers show a smaller limit than expected**

*Symptom.* The value in `anthropic-ratelimit-tokens-limit` on a Claude API response is lower than you expected for your organization, and requests are returning 429 errors.

*Likely cause.* The three `anthropic-ratelimit-tokens-*` headers (`-limit`, `-remaining`, `-reset`) don't always describe the organization. They describe the tightest limit currently in effect. If a workspace has its own per-minute token limit and has gone past it, the headers report that workspace's figures. When no workspace limits apply, they give total tokens remaining, with input and output tokens added together.

*Step 1: identify the workspace.* Read the `anthropic-workspace-id` response header. It contains the ID of the workspace that your API key or access token resolved to, which is the workspace the request counted against.

*Step 2: look up its limits.* The Rate Limits API returns current rate limits for the organization and for workspaces. If the workspace cap proves too tight, the same API can set workspace rate limits.

*Step 3: consider the neighbors before changing it.* With an organization limit of 2,000,000 input tokens per minute and a workspace capped at 1,500,000, other workspaces keep 500,000 while that workspace runs flat out. They have 1,000,000 when it uses 1,000,000 and 2,000,000 when it uses none. Raising the cap shrinks the first of those numbers.

*Step 4: retry at the right time.* If the 429 includes `retry-after`, wait that many seconds, since an earlier attempt might fail. The header isn't on every 429. A 429 caused by the monthly spend cap never has it, so its absence is a reason to check whether the cap was reached.